A failed upload was the result when Claude Code versions earlier than v2.1.221 ran an ultrareview on a checkout that had commits but no branches. They tried to cover every tracked file, although Claude Code can't build the git bundle it uploads from a repository that lacks branches or other refs. Later versions, starting with v2.1.221, stop `/code-review ultra` up front with the error `Your checkout has no branches (detached HEAD only)`.